Marketers using an email campaign tool like to see five subject lines and pick one. The tool gets all five from a single OpenAI SDK call, and that call fails with a 400 error once the client is aimed at Claude.

The cause is `n`, the request field for how many choices come back. In the OpenAI SDK compatibility layer, which lets an OpenAI client reach the Claude API, `n` has to equal exactly 1, and every other value is rejected with a 400 error. Correspondingly, `choices[]` in the response always has a length of 1. The tool can repeat the request:

```python
lines = []
for _ in range(5):
    response = client.chat.completions.create(
        model="claude-opus-5-6",
        n=1,
        messages=[{"role": "user", "content": "Write a subject line for our spring sale."}],
    )
    lines.append(response.choices[0].message.content)
```